For troubleshooting, a developer behind a home-brewing advice bot has her worker append every message and tool result to a file. Months later she wants to keep just the recent entries and wonders whether Anthropic trims that file or can tell her what it holds.

Anthropic does neither. When Claude Managed Agents (beta) runs with self-hosted sandboxes, conversation content and tool outputs flow through the developer's worker, the process that serves sessions from the work queue, and remain in her environment. Once content is delivered, Anthropic has no visibility into what the worker does with it, and it sits outside Anthropic's data lifecycle controls.

Retaining, redacting or deleting that data is her responsibility, under her own policies. If she wants only recent entries, she sets that rule and builds the pruning herself.